**Which rate limit headers should our Claude API wrapper log?** *First week with this API, and I'd like a complete list before I write the middleware.*

Responses from the Claude API report the limit being enforced, your current usage, and when the limit resets. The `anthropic-ratelimit-*` names follow a grid: four groups, each with three suffixes.

| Group | Header prefix |
| --- | --- |
| Requests | `anthropic-ratelimit-requests` |
| Tokens | `anthropic-ratelimit-tokens` |
| Input tokens | `anthropic-ratelimit-input-tokens` |
| Output tokens | `anthropic-ratelimit-output-tokens` |

Append `-limit` for the maximum allowed within any rate limit period, `-remaining` for what is left before you are rate limited, and `-reset` for the time when that limit is fully replenished. That makes twelve headers, for example `anthropic-ratelimit-output-tokens-reset`.